**Q: Changing `action` from allow to block on a Claude Tag domain entry gives me a 400 and no error code. What am I missing?**

Probably three fields inside `match`. The Claude Tag API, a beta for Claude Enterprise organizations only, won't flip a Bundle's domain entry between allow and block unless the same update request also carries `ports`, `methods`, and `path_patterns`. Without them you get `400` with no error code. The requirement applies in both directions, so block to allow needs them as well.

In the Python SDK, these arguments to the update call make the entry block every request to its hosts:

```python
match={"ports": None, "methods": None, "path_patterns": None},
action={"type": "block"},
```

In the Ruby SDK, `methods` is named `http_methods`.